Planning a key that both reports analytics and reads compliance records for a Claude Enterprise organization means finishing two tasks before opening the key form. One is enabling the Compliance API, which any Compliance API scope calls for. The other is obtaining access to the Claude Enterprise Analytics API, which the `read:analytics` scope calls for. Each task applies only when the Enterprise Admin API key needs the corresponding scopes.